"How many separate jobs is this?" asked the operations lead at a hotel booking platform whose guest-messaging feature runs on Claude for hundreds of hotels. She had a blank spreadsheet for tracking the rollout of stronger safeguards and no idea which rows it needed or whether they repeated.

For a company that serves Claude to its own customers, setting up the organization for Enterprise Frontier Safeguards (EFS) on Claude Platform has three parts: the terms, the bucket, and the workspaces. The company does this setup once. The guide titled "Set up your organization" covers it, so her sheet starts with three rows.

EFS is in beta and is offered under the company's agreement with Anthropic. A business with no customers of its own on Claude takes a different path, "Set up Enterprise Frontier Safeguards on Claude Platform." If customers' traffic runs on another platform, "EFS availability" is the starting point.